Actual live stream ingestion, low-latency continuous media and server-push media transport are all handled by the `rtms` skill in the Zoom plugin for Claude, and Claude is told to route such requests there. The instruction appears in the plugin's `scribe` skill, which notes that no documented real-time streaming API surface is exposed by the file and batch transcription service it describes, Zoom AI Services Scribe.